**Claude Code's Write tool can overwrite a file the model never opened this session, can't it?**

For newer models, yes. Claude Code 2.1.228 changed the Write tool so that newer models can overwrite an existing file they haven't read in the current session, which brings Write in line with the Edit tool's rules. Older models did not get this change, and they still have to read the file first. The 2.1.228 release note draws the line only as "newer models" and "older models" without naming individual versions.